Brand colors, type styles and fonts can reach every deck, design and prototype that Claude makes, and a team's real components can appear in two of those: designs and prototypes. All of this comes from the design system, the reusable record of a company's design decisions that teaches Claude the brand. Real components are used only if the design system contains them. The feature is in beta for Pro, Max, Ultra, Team and Enterprise plans and is absent from Free.